**Tray.ai in the Claude marketplace**

Tray.ai is one of the plugins listed in the Claude marketplace on claude.com. Its listing carries the tagline "Automate 700+ apps & workflows with governance" and an "Add to Claude" link. The plugin connects Claude to a user's applications, and it lets that user build and automate workflows. A workflow, in this sense, is a business process made of steps, and automating it means having software carry out those steps.

Five business areas are named as places where these workflows apply: marketing leads, sales opportunities, orders, renewals and reporting. The list ends with "and more", so the five are examples and not the full range.

The number in the tagline returns in the description of the plugin's reach. According to the listing, Tray.ai has 700+ connectors, a connector being the link to a particular application. The listing also says that Tray.ai supports complex, multi-step workflows. From those two points it draws a broad claim, that Tray.ai "can handle virtually any automation your business needs." That statement is the listing's own description of the product, and the word "virtually" is part of it. The figure is likewise given as "700+" and not as an exact count of connectors.